**`plugins.versions.retrieve` and `plugins.versions.download` in the Anthropic TypeScript SDK**

`client.beta.organization.plugins.versions.retrieve(version, { ...params })` sends GET /v1/organizations/plugins/{plugin_id}/versions/{version} and returns a `BetaPluginVersion`. `client.beta.organization.plugins.versions.download(version, { ...params })` adds `/content` to that path and returns a `Response` carrying the version's content. These two beta methods work on a single version of an organization plugin, and their positional argument is the version, not the plugin ID.

```ts
// -> BetaPluginVersion
await client.beta.organization.plugins.versions.retrieve(version, { ...params });

// -> Response
await client.beta.organization.plugins.versions.download(version, { ...params });
```